Omar oversees Claude for a ministry with a dozen divisions. He has picked one set of add-on packages for everyone, but division owners keep adding their own, and he has been emailing reminders to leave the list alone.

Claude for Government lets him enforce this with a lock. Plugins are normally added at either the tenant or the organization level: tenant plugins flow to every organization, and a plugin that an organization adds with the same name takes priority for that organization's members.

As a tenant administrator, Omar goes to **Settings > Config** in the admin portal and opens the **Plugins** card. He locks the plugin list under **Advanced: raw configuration** on that card. The lock makes the list read-only for organizations, which in his setup are the divisions. Locking the list this way is a tenant administrator's action.